Having just renewed his Zoom credentials from the terminal, Farid, an independent podcast producer, looks at the response and sees two new values. He is unsure which to keep and whether Claude Code needs anything further from him.

The MCP setup guide in the partner-built Zoom plugin for Claude lists what follows a successful Zoom OAuth token refresh. Farid replaces the stored access token, replaces the stored refresh token as well, and treats the previously used refresh token as spent. The guide advises handling refresh tokens as single-use.

Because he injects tokens through environment variables, one more step applies. He updates the variable and then restarts Claude Code or re-enables the plugin:

```bash
export ZOOM_MCP_ACCESS_TOKEN="YOUR_ACCESS_TOKEN"
```